**Q: How do I switch the model on an existing Claude Managed Agents agent? Also, can I null it out?**

Set `model` in the body of the beta Update Agent request, `POST /v1/agents/{agent_id}`. The parameter takes one of two forms. The simple form is a model string:

```json
{
  "model": "claude-opus-5-5"
}
```

The other form is a `model_config` object (`BetaManagedAgentsModelConfigParams`), which gives additional configuration control beyond naming the model.

Nulling it out is not possible, since `model` cannot be cleared. That sets it apart from fields such as `system` and `description`, which null does clear. If you want the agent to keep the model it already has, leave `model` out of the request.